**Quick check: in the 3-statement-model skill's cash flow layout, CapEx is the only investing line and dividends go under financing?**

Correct on both counts. The formula reference of the 3-statement-model skill, in the model-builder plugin of Anthropic's anthropics/financial-services repository, defines cash from investing (CFI) as minus CapEx, linked to the D&A schedule. Cash from financing (CFF) has four lines:

```
  + Debt Issuance (LINK: Debt)
  - Debt Repayment (LINK: Debt)
  + Equity Issuance (LINK: BS Common Stock/APIC)
  - Dividends (LINK: RE schedule)
  = CFF
```

Debt issuance and repayment both link to the debt schedule. Equity issuance links to Common Stock/APIC on the balance sheet (BS), and dividends link to the retained earnings (RE) schedule.